**Q: I set Domain allowlist to All domains, which should be the most open choice, yet our Claude Code cloud sessions still can't reach the hosts I allowed. We have the unified HIPAA configuration applied. What's wrong?**

**All domains** is the cause. With the unified HIPAA configuration applied, while **Domain allowlist** under **Allow network egress** is set to **All domains**, Claude Code cloud sessions can't reach any domain you allow there.

As an Owner, go to **Organization settings > Capabilities** and change **Domain allowlist** to **Package managers only** or **None**. Accept the notice if one appears. List each other host by exact name under **Additional allowed domains**. Developers then select **Limited** in their personal environment's **Network access** selector, save, and start a new session.